**Controlling connectors in third-party Cowork deployments and on local machines**

An organization that deploys Claude Cowork on a third-party platform should use MDM for connector control, because the grants on Claude Enterprise custom roles don't reach that deployment. A connector running locally on a member's own machine is likewise unaffected by those grants. Only connectors the organization has added under Organization settings > Connectors fall under custom-role connector permissions.